**Q: Is this a typo? The Compose file for Claude's MCP tunnels quickstart has `- TUNNEL_TOKEN` with nothing after it.**

That line is correct as written. In the quickstart for MCP tunnels (research preview on Claude Platform), the `cloudflared` service names the variable and gives it no value in the file:

```yaml
environment:
  - TUNNEL_TOKEN
```

The token is set in your shell earlier, using the value copied from the tunnel's **Connection** section in the Claude Console. On macOS or Linux:

```bash
export TUNNEL_TOKEN='eyJ...'
```

In Windows PowerShell:

```powershell
$env:TUNNEL_TOKEN = "eyJ..."
```

Replace `eyJ...` with your real token and set it before you run `docker compose up -d`. There is nothing to fill in on that YAML line.